**Which event gives a Managed Agents session a graded goal, and where does its ID come from?**

I need something to match against later grading events.

**Answer:** In Claude Managed Agents (beta), you start an outcome, a described result graded against a rubric, by sending `user.define_outcome`. This example points to a rubric uploaded as a file:

```json
{
  "type": "user.define_outcome",
  "description": "Build a DCF model for Costco in .xlsx",
  "rubric": { "type": "file", "file_id": "file_01..." },
  "max_iterations": 5
}
```

On receipt, the event is echoed back to you with a `processed_at` timestamp and an `outcome_id`. The Java SDK spells these `processedAt` and `outcomeId`, PHP uses `processedAt` and `outcomeID`, and C# and Go use `ProcessedAt` and `OutcomeID`. The `span.outcome_evaluation_*` grading events also carry `outcome_id`.